With the filings downloaded, a junior developer at an insurance firm asks Claude how to begin and whether he can simply run every cell. The knowledge-wiki quickstart in anthropics/claude-quickstarts is opened with:

```bash
jupyter lab distill_documents_into_knowledge_wiki.ipynb
```

Its setup file, `skill.md`, has Claude recommend that he read the "How it works" part of `README.md` before running cells. The reason is that the pipeline has a few steps that are not obvious. A schema is seeded into the memory store, where the wiki is kept as plain markdown. One message states the goal and names the agents. Checks are made on what ran. The read-only analyst attach matches how the finished wiki is asked questions, which is read-only.